The `build-mcp-server` skill in Anthropic's mcp-server-dev plugin gives four reasons for preferring a remote streamable-HTTP server, a hosted service speaking the Model Context Protocol (MCP). First, there is zero install friction, because users just add a URL. Second, one deployment serves all users and the developer controls upgrades. Third, OAuth flows work properly, since the server can handle redirects, DCR and token storage. Fourth, it works across Claude desktop, Claude Code, Claude.ai and third-party MCP hosts.